Residents of an apartment complex ask a chatbot about the building handbook. The handbook was uploaded to Claude Platform earlier and the Java service stores its ID, yet the code still reads the file from disk and base64-encodes it for each question.

A document held in the Files API can be referenced by its ID instead. In the Claude Java SDK, the `DocumentBlockParam` builder, which creates document content blocks, has a shortcut for this: `.fileSource(id)`. It stands in for the base64 source that the service builds today.

```java
DocumentBlockParam doc = DocumentBlockParam.builder().fileSource(id).build();
```

The block is then sent like any other document, on the `MessageCreateParams` builder:

```java
.addUserMessageOfContentBlockParams(List.of(
    ContentBlockParam.ofDocument(doc),
    ContentBlockParam.ofText(TextBlockParam.builder().text("When are quiet hours?").build())))
```

Here `id` is the handbook's Files API identifier that the service already keeps.